A marine engineer spends most of his shifts in a ship's engine room, and his brother repairs lines on transmission poles. Both wonder whether any AI assistant is meant for people who work beside machinery and away from a desk.

Resolve is built for that kind of work. It is the flagship product of IFS Nexus Black, a company that makes AI-powered software for manufacturing, field service, energy, aerospace and defense. Resolve is an AI assistant built on Claude, and it works alongside engineers on transmission poles, in engine rooms and out in the field. It helps by analyzing equipment images and correlating sensor readings to spot what humans might miss. According to Anthropic's customer story on IFS Nexus Black, Resolve is the first major product from the company's work with Anthropic, and its applications will continue to extend beyond emergency response and manufacturing.